**The workspaces a Claude Platform organization starts with**

A workspace on Claude Platform is a division inside an organization that separates projects, environments, or teams while billing and administration stay centralized. Most workspaces are created on purpose, but two come into existence without anyone planning them.

The first is the default workspace. Every organization has one, and it is permanent: it cannot be renamed, archived, or deleted. It has no member list of its own, because access to it follows each member's organization role.

The second is the Claude Code workspace. Anthropic creates it automatically the first time a member of the organization signs in to Claude Code with a Claude Console account. Its job is isolation: the API keys, usage, and rate limits of Claude Code are kept apart from the organization's other workloads.

Beyond these, an organization adds workspaces as needed, up to a default ceiling of 1,000. Archived workspaces are left out of that count, and so is the default workspace. An organization that needs more than 1,000 contacts its account team.

A newly created workspace is already reachable by some people. Organization admins receive the Workspace Admin role in all workspaces automatically, and organization billing members receive the Workspace Billing role the same way. Organization users and developers get no such automatic grant. Someone has to add them to each workspace manually, so a developer who works in three created workspaces must be added three times.